`transcript_page_read_limit_exceeded`, the Claude Compliance API's 400 code for a transcript page too large to read, can also come back on an oldest-first request to `GET /v1/compliance/apps/sessions/local/{session_id}/messages`. Do not retry in that case either. Keep the pages already read, record the session as incomplete, and continue with the rest of the export. Then contact your Anthropic representative and include the `request-id` response header.